**True or false: five claims about the Claude Platform Skills API**

Decide on each claim before reading the verdict. In the paths below, `{id}` stands for a skill's ID and `{version}` for one of its versions.

**1. "Skills and skill versions support different sets of actions."**
False. Both levels get the same four verbs: create, list, get and delete.

**2. "A `DELETE` is sent to a collection path such as `/v1/skills`."**
False. At both levels the collection path (`/v1/skills` or `/v1/skills/{id}/versions`) takes `POST` and `GET`. `DELETE` belongs to the single-item paths, `/v1/skills/{id}` and `/v1/skills/{id}/versions/{version}`, which take `GET` and `DELETE`.

**3. "`DELETE /v1/skills/{id}` is how you drop an outdated version."**
False. That call is Delete Skill. Its path carries the skill ID and nothing else, and it is the call for removing the skill itself.

**4. "Removing one version requires two values in the path."**
True. Delete Version is `DELETE /v1/skills/{id}/versions/{version}`, and it needs the ID of the skill along with the version to be removed.

**5. "The API offers one list operation."**
False. It offers two, at different scopes. List Skills, `GET /v1/skills`, answers the question of which skills exist. List Versions, `GET /v1/skills/{id}/versions`, answers the narrower question of which versions belong to one named skill.

**Applying the answers.** Suppose `skill_abc123` has an old version that you want gone while the skill stays. Claim 5 points to `GET /v1/skills/skill_abc123/versions` for seeing that skill's versions, claim 4 supplies the Delete Version call for the one you choose, and claim 3 identifies the shorter `DELETE` path as the wrong call for this job.